An engineering director at an online retailer has several AI trials running, and none has become something the business uses every day. He has to decide which project deserves real investment, and he would like to hear how other companies made that choice and got past the trial stage.

One Code with Claude session addressed those questions directly. "Building AI-native across industries with NTT, Mizuho and Mercari" covered three topics: where each company placed its first serious bet, what it took to get from pilots to production, and the bets coming next. The first topic matches his decision about where to commit. The second matches his stalled trials, since it concerns the step from a pilot to production use. The third looks ahead to the bets still to come.